To see the list of agent events in anthropics/commerce-agents, a developer reads the module docstring of the file that defines `AgentEvent` alongside `ToolOutcome` and `to_sse`; that file is `streaming.py` in the `commerce_common` package. For work on `ui_partial` frames the relevant name is `enrich_partial`, which sits next to `run_presentation`, `PresentationComponent` and `PresentationExtension` in another module of the same package, `presentation.py`.